# A pairing session on Claude's `wait` tool

Two engineers are adding async tools to a support agent on the Claude Messages API. A slow `rebuild_index` call gets a running result (`status: "running"`), and Claude can then call the declared `wait` tool.

**Mira:** When `wait` comes in, do I keep the HTTP request open?

**Tom:** There's nothing to keep open. The response has already returned. Holding a wait call means that you don't answer it yet.

**Mira:** Until when?

**Tom:** The first of three things: a running call has a result for you to send, the user says something, or the time limit passes.

**Mira:** Then I hold every `wait`.

**Tom:** Check two cases first. Claude can call `wait` when nothing is running. No result can arrive, so answer at once. If that message has no late result and leaves no call running, Anthropic's recommended `content` is `No call is running.`

**Mira:** And the second case?

**Tom:** The response calls `wait` plus another tool, say `lookup_order`. A single `user` message answers all of a response's calls. Sit on the wait, and the first result of `lookup_order` sits with it.

**Mira:** Does that apply only to the tools that we run?

**Tom:** It also covers a server tool call or an MCP connector call that has no result. Don't hold in those cases either.

**Mira:** Our rebuilds can be long. Is a long hold free, since no connection is open?

**Tom:** It isn't free if we use prompt caching. When a wait lasts longer than the cache's lifetime, the cache is lost, so weigh that when you choose the limit.